**Q: What exactly lands in the static prompt versus the per-request part, for the shopping agent and the merchant agent?**

In the anthropics/commerce-agents repository, each role's `prompt.py` has two builders.

`build_static_system(config, skills)` renders identity, the most-turns rules, the fence notice and the skill index from the config and the installed skills. Its output is the same bytes for the life of a deployment.

`build_dynamic_context(...)` renders the per-request material inside the role's data fence. For the shopping agent that means preferences, memory facts, the cart, the page, the account block and the time. The merchant agent gets the store context, memory facts and the time. Backend context blocks have their own size cap.